**Should I pre-create memory store directories on my worker host, and are they the real data?**

Leave the per-store directories to the worker, and treat them as copies. When a self-hosted worker for Claude Managed Agents (beta) claims a session, it makes one directory for each attached memory store at `/mnt/memory/<store>/`. It removes them after finishing with that session or when you stop the worker gracefully. That cleanup touches only the local copies, while the memories stay in the store.

To learn a directory's full path, read the session's memory store resource. The field is `mount_path`, named `mountPath` in Java and PHP and `MountPath` in C# and Go, and it holds a value like `/mnt/memory/user-preferences/`.